A support technician at an events company has written all his how-to guides around the browser. When colleagues sign in to a connector from Claude Desktop, the sign-in sometimes completes in the app, and the guides no longer match.

An administrator on a Team or Enterprise plan can set the Boolean policy key `disableConnectorSignInInApp` to true, so that a connector sign-in started in Claude Desktop finishes in the browser. With the default, false, Claude Desktop can finish it in the app. A misspelled value counts as true.

The key requires Claude Desktop 2.26454.0 or later, and the app must be quit and reopened after a change. If the policy template doesn't list the key, it has to be added by hand. It doesn't cover a sign-in that a local Code session or Cowork task runs for its own MCP (Model Context Protocol) server.